**Handing a spreadsheet to an agent without pasting it**

Every evening, a food-truck fleet's back office pastes rows of sales figures into a message for its agent. The developer would prefer that the agent open `data.csv` as a real file.

Claude Managed Agents (beta) handles this in two steps. First, upload the local file to get a file ID. Second, list that ID in the session's `resources`, with a `mount_path` for the file. A session is one run of an existing agent in an existing environment. In TypeScript:

```typescript
import fs from "fs";

const file = await client.beta.files.upload({
  file: fs.createReadStream("data.csv"),
});

const session = await client.beta.sessions.create({
  agent: { type: "agent", id: agent.id, version: agent.version },
  environment_id: environment.id,
  async_tools: { type: "enabled" },
  resources: [{ type: "file", file_id: file.id, mount_path: "/data.csv" }],
});
```

The order matters, because the `resources` entry needs the `file.id` that the upload returns.